Red "too long, cut off" badges cover a catering company's Cowork transcript viewer, even on tiny blocks. The developer tied the badge to one boolean field and assumed that it referred only to length.

In Compliance API local session transcripts (Claude Enterprise organizations), `truncated: true` also marks content that was omitted. It appears in these cases:

* A `text` placeholder of the form `[<block type> content not shown]` replaces an image, a PDF, or another binary or structured block.
* A `tool_result` block had non-text items removed and replaced by one `[N non-text item(s) not shown]` entry.
* A `text` block lost its citation metadata, while the text itself was kept.

A menu photo dropped into a session comes back like this:

```json
{"type": "text", "text": "[image content not shown]", "truncated": true}
```

A badge reading "some content not shown" describes the flag more accurately.